The shopping agent in Anthropic's commerce blueprint lives inside a company's app or website. To connect it, the blueprint includes integration points for five things: catalog, cart, checkout, customer preferences and order history. Payment is left to the company, which can handle it through its existing checkout or through an agentic payments provider.